Who should be restricted determines which Claude Code key an administrator uses for the desktop Browser pane. When the aim is to stop Claude's tools from working on external pages, the key is `browserExternalPageTools`. When the aim is to confine the pane to localhost for both the people using it and Claude, the key is `disableBrowserExternalNavigation`. Each must be delivered through the organization's managed settings, since no other settings file is in scope.